**The advisor model reads your prompts as quoted material**

The advisor model in Claude's advisor tool (`advisor_20260301`, beta) is the higher-intelligence model that an executor model consults partway through a task. It receives both the system prompt and the user messages, presented as quoted context that describes the executor's task. As a result, wording affects compliance. The advisor follows text that speaks to it directly, for example a line beginning "Advisor:", much more reliably than a third-person description of how the advisor ought to behave.